Mirroring the entire deployment folder looks like the quickest way for a landscaping company's developer to stand up a second machine for Claude's crew-scheduling tools. That would bring along every file, including the first machine's token.

For an added Docker Compose host on a Claude Enterprise MCP tunnel, the copy list is short: `docker-compose.yaml`, `config/`, `data/tls.crt` and `data/tls.key`. The connect token is separate. He asks an Owner or Primary Owner for one named for this host, then stores it in `data/connect-token` from the deployment directory:

```bash
(
  sudo -v && printf 'Connect token: ' && read -rs TOKEN; echo
  [ -n "$TOKEN" ] && printf %s "$TOKEN" |
    sudo install -m 0400 -o 65532 -g 65532 /dev/stdin data/connect-token &&
    sudo ls -l data/connect-token
)
```

The copied TLS files need owner `65532` and mode `0600`, and any transfer copy is deleted.